**Before a user deletes their workspace in my app, I want them to re-enter their Claude login. Which request parameter triggers that?**

The two parameters that developers usually reach for won't do it. With signing in with Claude, which is a Beta Service, neither `prompt=login` nor `max_age` makes the person sign in to Claude again, so your app can't use them to force a new login.

What you can get is the time of the last login. Read the `auth_time` claim to learn when the person last signed in to Claude, and let your own logic decide what to do with that time. Claims arrive in the ID token, so the request's `scope` has to include `openid`.